An identity administrator named Tomás runs the Claude apps gateway for his engineering department. His sign-in provider doesn't hand over a plain list of group names. It gives a list of objects, and only some of the entries hold the groups he needs. He wants the gateway to pick out those entries.

Claude Code 2.1.331 added a gateway setting for this case, `oidc.groups_jsonpath`. It reads groups from the matching entries of a list of objects. Tomás describes which entries match with a JSONPath expression, JSONPath being the query syntax specified in RFC 9535.

One limit matters when he writes that expression: the Claude apps gateway supports a small subset of JSONPath, so the whole of RFC 9535 isn't available to him.